"Card Not Rendering" is the part of the Zoom plugin's team-chat troubleshooting guide that handles Zoom Team Chat cards that fail to display. It recommends two steps. One is to validate the card's JSON payload against known-good examples. The other is to simplify to a minimal card and then add components incrementally. The guide ships with the partner-built Zoom plugin in Anthropic's knowledge-work-plugins repository on GitHub, inside the team-chat skill.